**I clicked Delete ten minutes ago and the row is still listed. Did it fail?**

*This is an EFS storage destination for an S3 bucket, in the Claude Console on Claude Platform.*

Not necessarily. For Enterprise Frontier Safeguards (EFS, beta), the delete starts when you select **Delete** in the row's menu under **Storage destinations** on the Data retention page. If the Claude Console refuses it, the message tells you why.

When the row is still there after a few minutes, as yours is, open the same menu and select **Finish deleting**. If it's still listed after an hour, contact your Anthropic account team. Keep Anthropic's access to the Amazon S3 bucket until the row has gone.